**Noticing a failed managed hook in a Claude Code run**

Three kinds of managed hook failure may leave a run going: the hook is unable to run, it times out, or the JSON it returns is invalid. Since Claude Code 2.1.348, a run that carries on past one of these failures reports it with a warning on stderr. This applies to `claude -p`, and on Windows it is limited to text output shown in a terminal.